An enterprise prospect for a call-center analytics product expects heavy, unpredictable volume and asks whether it can avoid a monthly ceiling entirely, or set one in the thousands of dollars. The developer remembers a $50 limit from pre-launch trials and hesitates.

The product is a Linked billing app (Claude Platform OAuth, in beta), billing Claude API requests to the customer's linked organization, and it's now live. In that state the spend cap, which limits monthly billing to that customer, is optional. On the approval page the amount field begins empty, and **Continue without a limit** is offered. A cap has no practical maximum, and the customer can remove it later in the Claude Console.

These freedoms last only while the app is live. If a change to its name, logo, homepage, or redirect URIs goes to review, new connections are limited to test users and cap changes follow the $50 USD testing rules until approval.